A storage destination for a customer's own Enterprise Frontier Safeguards (EFS) bucket can no longer be deleted by the platform after a workspace uses the bucket. The platform is the business that serves the customer with Claude. The customer should accordingly plan to retain the bucket, to retain the key if they hold one, and to leave Anthropic's access to the bucket and key in place.